# Worked Example: Filling In Claude Code's GitHub Enterprise Form

Two administrators each want Claude Code cloud sessions on their company's repositories. Both use the GitHub Enterprise Server (GHES) admin setup, part of the GHES support available for Team and Enterprise plans.

**Priya: a self-hosted instance with a private certificate authority**

Priya's company runs GHES at `github.example.com`. She first confirms the two prerequisites: she holds the Owner role in the Claude organization (Primary Owner also qualifies), and she has permission to create GitHub Apps on the GHES instance.

She opens **Organization settings > Git providers** and finds the GitHub Enterprise section. No instance is connected yet, so she clicks **Connect** and selects **Set up automatically**. Had an instance already been connected, she would have clicked **Add instance** instead.

| Field | Her entry |
| :- | :- |
| Display name | `Engineering GHES` |
| Hostname | `github.example.com` |
| CA certificate (optional) | The company's CA certificate |

Her first idea for the name, `Engineering GitHub Enterprise`, exceeded the limit of 20 characters. She fills in the certificate field because it is meant for instances that use a self-signed or private certificate authority.

**Tomás: GitHub Enterprise Cloud with data residency**

Tomás is an Owner at a company whose code is on GitHub Enterprise Cloud with data residency. To run cloud sessions there, he follows the same admin setup as Priya and enters his enterprise's hostname, `acme.ghe.com`.